**The organization IP allowlist**

An organization's IP allowlist limits the IP addresses that your requests can come from, and an organization admin sets it up. It is an optional step in securing Claude Managed Agents (beta). Consider it when two conditions both hold: you use the first-party Claude API, and your organization's requests come from fixed public IP addresses that you control. Any address you miss can be locked out.